**Resend, or contact the account team?**

Some failed bucket attaches can be fixed and resent, such as an unactivated Google Cloud Storage bucket or an `external_storage_id` that doesn't match External Storage in your organization. The Claude Admin API reports those as `storage_not_attachable`, and any other reason in its `message` goes to your Anthropic account team. For `storage_verification_failed`, do what `error.details.failed_checks` says, and talk to the account team before you register a different bucket. With both codes, found in `error.details.error_code`, nothing was changed unless the `message` lists saved changes. This covers Enterprise Frontier Safeguards (EFS), in beta.